**The 2.5 percent cache read rate of Claude Fable 5.1**

Cache reads, meaning input tokens read from the prompt cache, are priced at $0.25 USD per million tokens on Claude Fable 5.1. That is 2.5 percent of the model's input price. The figure is specific to Claude Fable 5.1, and other models have their own cache read prices. At this rate, compacting a conversation early, that is, condensing its history in order to save money, can be the wrong trade-off between cost and intelligence. Applications on Claude Fable 5.1 should experiment with later compaction points.